Anyone who contributes to the Anthropic SDK for Java accepts a licensing term by the act of contributing. The term appears in the CONTRIBUTING.md file of the anthropics/anthropic-sdk-java repository, which refers readers to the `LICENSE` file. What the contributor agrees to is that their contributions are licensed under the Apache License, Version 2.0.